**I searched the Workspaces page for the EFS rules that govern newly created workspaces and found nothing. Wrong place?**

You want a different page. For Enterprise Frontier Safeguards (EFS), in beta on Claude Platform, that setting is called **Policy for new workspaces**, and it sits on the Data retention page of the Claude Console:

```
https://platform.claude.com/data-controls/retention
```

At the top of that page you can switch between **Organization** and an individual workspace. Select **Organization**, then find **Policy for new workspaces**. You use the same spot to set the policy the first time and to change it later. The **Organization** view is also where you add your bucket and register your encryption key, which should happen before the policy requires them.